Workspace-scoped resources matter when a Claude workload switches workspaces during zero data retention (ZDR) traffic separation, because the workload can't reach some resources from the workspace it left. Check which resources are scoped to a workspace. A workload that handles more than one group, for example both ZDR-eligible and ineligible end customers (your company's customers), should pick the workspace for each request from your eligibility results. This holds on the Claude API, Claude Platform on AWS, and Claude Models on Google Cloud (Anthropic managed).